# Review questions: hardening runners behind the self-hosted Agent Proxy

These questions cover Claude Code self-hosted runners that use the Agent Proxy, which is in public beta.

**Can the example runner image be used unchanged?**
No. It runs as root, and the runner has to be a non-root user with no capabilities, no route to more privileges, no `sudo` rights and no extra groups. That user needs a home folder and a writable `--base-dir`.

**How is that done on each platform?**
On a Linux VM, run `sudo useradd --create-home --user-group --shell /usr/sbin/nologin claude`, then `sudo install -d -o claude -g claude /workspace`. Docker containers start with `--cap-drop ALL --security-opt no-new-privileges`. In Kubernetes, the Dockerfile creates a UID 1000 user and sets `USER 1000:1000` between the CA lines and `ENTRYPOINT`. The pod sets `runAsNonRoot: true`, `runAsUser`, `runAsGroup` and `fsGroup` to 1000, `seccompProfile` type `RuntimeDefault`, `automountServiceAccountToken: false`, `allowPrivilegeEscalation: false` and `drop: ["ALL"]`.

**Why does a runner Job set `backoffLimit: 0` and `restartPolicy: Never`?**
They stop Kubernetes from starting a runner a second time with the same secret.

**When is the `restricted` Pod Security Standard turned on?**
It is enforced after the pod template has the non-root settings. The standard matters because an account allowed to create Jobs can launch any pod in the runners' namespace.

```bash
kubectl label --overwrite namespace claude-runners pod-security.kubernetes.io/enforce=restricted
```

**May the proxy run in the runners' cluster?**
Yes, if an admission policy also rejects pods in the runners' namespace that target the proxy's nodes. Otherwise, use a VM or a separate cluster.

**Does a git sign-in on the machine work for clones?**
Without Anthropic-managed git or a `checkout` hook, HTTPS clones pass through the proxy without it, so the credential goes in a Claude Tag bundle. A `checkout` hook's clone on such a runner skips the proxy, and the runner egress rule blocks it.